How soon does a visit follow a booking? For one in three appointments, the gap between booking and the visit is within 48 hours. That share is reported by the Claude marketplace listing for Zocdoc, a plugin through which users see open appointments with in-network doctors and book them instantly in a Claude chat.